`pending is None` is the condition that background compaction (Claude API, beta) adds to the compaction loop's size check, so that no new summary request starts while one is running. Anthropic's Python example combines it with two other tests: the conversation exceeds `COMPACT_AT_TOKENS`, which should be set near the real input budget, and the turn is not the last of `QUESTIONS`. Output tokens are included because the next request sends the reply as well.

```python
conversation_tokens = response.usage.input_tokens + response.usage.output_tokens
should_compact = (
    conversation_tokens > COMPACT_AT_TOKENS
    and turn < len(QUESTIONS)
    and pending is None
)
```